**Previewing `/import` before it writes anything**

*I'm wary of Claude Code's `/import` touching my config. Can I see what it would do first? And how does it behave without an interactive session?*

`/import` copies configuration from OpenAI Codex, Google Gemini CLI, or Cursor (Cursor needs v2.1.265 or later) into Claude Code, and two flags control how it runs. Add `--dry-run` to preview the import without writing anything. Add `--yes` to skip the interactive picker.

```
/import codex --dry-run
/import codex --yes
```

In non-interactive mode, which you enter with `-p`, `/import` lists what it found and gives you the command that confirms the import. It is unavailable on Amazon Bedrock, Google Cloud's Agent Platform, Microsoft Foundry, Claude Platform on AWS, through a Claude apps gateway, or with feature-flag fetching off.